A wrong Runtime ARN in the "Agent Session Started" GitHub comment is a cosmetic problem, though a confusing one, in the judgment of LEARNINGS.md from Anthropic's archived riv2025-long-horizon-coding-agent-demo. The cause is a default string, shown with placeholders as `arn:aws:bedrock-agentcore:<REGION>:<ORIGINAL_ACCOUNT_ID>:runtime/<ORIGINAL_RUNTIME_ID>`, that carries the original author's AWS account and runtime ID. Three places in `bedrock_entrypoint.py` use it as the fallback value when they read the environment variable `AGENT_RUNTIME_ARN`.